To nudge the model along, Svetlana adds a line of text such as "now summarize this" next to the database rows her Model Context Protocol (MCP) server sends back after running a query tool. Both go into one message.

That mix is not allowed under SEP-1577, the MCP proposal created on 2025-09-30 that brought tool calling to sampling, the feature where a server requests completions from the client through `sampling/createMessage`. A `SamplingMessage` with tool result content blocks MUST NOT contain any other content types.

A message's `content` can be an array of blocks, but once it holds a `ToolResultContent`, every block in it must be a tool result. Svetlana removes the text from that "user" message and leaves only the results. SEP-1577 preserves the accepted design; the current MCP specification gives the binding requirement.